**A listener that quits when things go quiet**

A bike-share operator has an agent study repair logs for hundreds of docking stations. The developer's listener process exits after ten quiet minutes, assuming the background job has finished, and it sometimes misses the ending.

The job is a workflow run in Claude Managed Agents (beta): one execution of a program that the agent wrote to run many agents. Silence is the wrong signal, because two events bound a run. `workflow_run.created` arrives when the agent starts it, and `workflow_run.status_ended` is always the last of that run's `workflow_run.*` events. Between them the run is open, whether it is running or idle (paused). This Python code works on events parsed as dictionaries:

```python
open_runs = set()

def track(event):
    if event["type"] == "workflow_run.created":
        open_runs.add(event["workflow_run_id"])
    elif event["type"] == "workflow_run.status_ended":
        open_runs.discard(event["workflow_run_id"])
```

The listener stays up while `open_runs` has entries.